**Q: Which works better in an Agent Skill: adjectives like "brief but informative," or actual samples?**

Samples do. When the quality of a Skill's output depends on seeing what good looks like, provide input/output pairs. They convey the desired style and level of detail to Claude more clearly than descriptions alone. The technique is called the examples pattern, and it is the same thing you would do in regular prompting: show an input, then the output you want for it.

````markdown
**Example 1:**
Input: Added user authentication with JWT tokens
Output:
```
feat(auth): implement JWT-based authentication

Add login endpoint and token validation middleware
```
````

This one pair shows the prefix, the length of the summary line and how much the body explains, all of which "brief but informative" leaves open.